A data manager drafting her part of a device trial protocol is unsure how much to say about how results get from the clinic into the database. Section 10.1.9.1, "Data Collection and Management Responsibilities", of the NIH/FDA Phase 2 and 3 IND/IDE protocol template in Anthropic's anthropics/healthcare repository lists what belongs there. She should give the type or types of data capture and any relevant data standards or common data elements in use. She should specify whether capture is paper or electronic, distributed or central, and batched or ongoing, along with related requirements and the expected time for submitting case report forms (CRFs). Finer detail goes elsewhere, in the document the template calls the MOP or in the data management plan. That includes descriptions of source documentation, the CRFs, instructions for completing forms, data handling procedures and data monitoring procedures.